**Q: Am I right that Moody's Credit MCP is purely quantitative, with only numbers like default metrics?**

No, it covers qualitative material as well. The Claude marketplace listing for Moody's Credit MCP describes it as a unified layer across the core credit data categories commonly used in risk assessment, and it names three things that the layer offers: financial analysis, default risk metrics and qualitative insights. Default risk metrics are therefore one part of three. An analyst who expected only figures will also find research from Moody's Ratings among the listed inputs, along with unstructured material such as company filings and news.